Naming a model and nothing else in a migration request produces a question first and edits later. Claude wants to know which code to touch: a list of files, a subdirectory, or the entire working directory. It makes no difference whether the codebase calls the Messages API or uses Managed Agents (beta), because the question stays the same. This check on unclear scope comes from the `migrate` subcommand of the `claude-api` Agent Skill, invoked as `/claude-api migrate`.